`/install-github-app` is the Claude Code command that installs the GitHub App and can also set up a GitHub Actions workflow. Version 2.1.187 (June 23, 2026) made the workflow setup optional. From then on, a user could install just the GitHub App and skip the steps for the workflow and the secret.